**Worked example: from one indemnification question to weekday drafts in Claude Cowork**

A lawyer receives a question about indemnification for Acme and wants a structured, cited memo, since a list of links would not serve. She follows Claude Academy's "Legal research" use case for Claude Cowork, listed at about 10 minutes.

She creates a local folder, `Research / Acme-Indemnification-Q`, holding two files: `research-request-and-facts.docx` with the request and relevant facts, and `memo-template-house-format.docx` for the house format. In the Claude desktop app she clicks **+ Add folder** and selects it. Claude will read from this working folder and write the memo back there, applying the law to the Acme facts.

Her prompt asks for case law and regulatory guidance via Thomson Reuters and dictates four parts: question presented, short answer, discussion grouped by authority and a list of open issues. Because that is the format her readers expect, she can edit the draft without rewriting it.

She then asks Claude to save the workflow as her own skill, `/research-memo`. To get first drafts without starting each one by hand, she has two routes: open **Scheduled** in the sidebar, or ask Claude. She asks:

```
Set up a scheduled task for weekdays at 9am: check Research/Intake for new requests and run /research-memo on each one, saving the memo to a subfolder named for the question.
```

An active task titled "First-draft research memo" now runs every weekday at 9am, saving each cited memo under its question's name.